**How do I make Anthropic stop using my Draining S3 bucket for good?**

*Our bucket for Enterprise Frontier Safeguards says Draining. What ends it?*

Delete the bucket's storage destination. With customer-owned storage for Enterprise Frontier Safeguards (EFS, in beta), the storage destination is Anthropic's record of your bucket, called External Storage in the Admin API. **Draining** means that no workspace uses the bucket now, but one did, and the status doesn't change by itself. Deleting the destination is the step that ends Anthropic's use of that Amazon S3 bucket.

You can't undo the delete. It also isn't open to every organization, so if you can't delete the destination, talk to your Anthropic account team before removing Anthropic's access.